One value accompanies all traffic between a Linked billing (beta) product and `auth.claude.com`, Anthropic's authorization server, down to the redirect that brings a customer to the approval page. It isn't a secret; it is public. Developers copy it from the top of the OAuth app's page in the Claude Console, where it is labeled **Client ID** and can be recognized by its `clid_` beginning.